Full workspace ARNs give a customer-managed encryption key (CMEK) policy on Claude Platform on AWS its narrowest scope, covering every call including `kms:DescribeKey`. In both service principal statements, set `aws:SourceArn` to a JSON array of ARNs in this form:

```text
arn:aws:aws-external-anthropic:<REGION>:<AWS_ACCOUNT_ID>:workspace/<WORKSPACE_ID>
```

`<WORKSPACE_ID>` is the workspace ID beginning with `wrkspc_`, not the compartment ID. Once the arrays are in place, the `StringEquals` entry becomes optional.